**Inspecting Claude models from C#: lifecycle stage, line and tool support**

A C# program may need to filter Claude models by lifecycle stage, or check model capabilities for web search and code execution support. The Anthropic C# SDK gained both abilities on 2026-10-07 in release 12.54.0. The lifecycle stage filter and fields belong to `/v1/models`. In that same release, each model object received one more field, named `line`.